Which label should win when a message reports broken hardware and also asks for product information? A Claude classifier, `claude-haiku-5-5` for instance, might struggle to single out the chief concern when a customer presents both in the same interaction. The developer can help by making clear how intents rank against each other, so that Claude orders what it extracts more reliably and finds the concern that matters most. The scenario being solved is issue prioritization confusion caused by multiple issues.